Diego's team keeps its incident runbooks in a GitHub wiki and doesn't plan to move them. He wants responders to open Claude Code in the right repository with a prompt waiting, but each link he writes turns into a bare label on the rendered page.

GitHub strips URL schemes other than `http` and `https` in READMEs, issues, pull requests, and wikis. That removes Claude Code deep links, the `claude-cli://` URLs that open Claude Code in a new terminal window.

The workaround on such platforms is to place the deep link in a code block, where the whole URL stays visible:

```text
claude-cli://open?repo=acme/payments&q=review%20open%20PRs
```

A responder copies that line and pastes it into the browser's address bar. Their machine must already have the `claude-cli://` handler registered. Claude Code then opens with the prompt filled in, and nothing is sent until the responder presses Enter.